Priya maintains a payments service, and her project's CLAUDE.md has grown a 30-line sequence of steps for shipping a release. She deploys twice a month, yet those lines sit in Claude Code's context during every bug fix.

Anthropic's June 18, 2026 article "Steering Claude Code: when to use CLAUDE.md, skills, hooks, and subagents" says that procedures like this belong in skills. A root CLAUDE.md file loads at session start and stays in context for the entire session, so every line costs tokens whether it is relevant or not. A skill loads only its name and description at session start, and its full body loads when the skill is invoked.

Priya should move the deployment runbook out of CLAUDE.md and into `.claude/skills/`. The article gives the same advice for a security review checklist.